**Refresh and revision schedule of Get Token Usage By Dimension**

`GET /v1/organizations/analytics/usage`, the Claude API's beta endpoint for token usage by dimension, typically refreshes its data every 4 hours. Values already reported can still be revised as late events arrive and reconciliation runs. Revisions continue until about 7 days after the end of the calendar month in which the usage falls; values for October 1, for example, can change until about November 7. The endpoint is not available to organizations with HIPAA readiness enabled.